**Q: How does Anthropic confirm that I own my app's domain? Do I upload a file to my site?**

It's done through DNS. For a Linked billing app (Claude Platform OAuth beta), the Claude Console displays **Prove your domain** and supplies a TXT record. Add that record wherever you manage the domain's DNS, then click **Check**. The domain is done when it reads **Proven**. If you're changing a live app and the dialog box names more than one domain, handle them one at a time: add the record for the first, click **Check**, and once it reads **Proven**, move on with **Next domain** or **Continue**. Allow for delay, since a DNS change can take up to 48 hours to take effect.